Eun-ji Perez is writing a typed wrapper for her company's internal API gateway and has to declare which Anthropic-specific headers a project label lookup accepts, and what type each one has.

For Get Project Tag Key in the Claude API (`GET /v1/organizations/apps/project_tag_keys/{project_tag_key_id}`), two headers are defined. `anthropic-version` is a string and is optional. `anthropic-beta` is an array of `AnthropicBeta` values, and every request must include `ce-project-tags-2026-10-09` in it, or the endpoint answers `404`.

A request might set them like this:

```
anthropic-version: 2026-10-21
anthropic-beta: ce-project-tags-2026-10-09
```

Her wrapper also passes an organization-level Admin API key with the `read:project_tags` scope. The Admin API for project tags is in beta for eligible Claude Enterprise organizations.